# Lab exercise: make a first computer use request in Python and read the reply

In this lab you ask Claude to act on a desktop through the computer use tool on the Claude API. The tool is a client toolset: Anthropic defines it, Claude uses it to take screenshots and drive the mouse and keyboard autonomously, and your application carries out every action in an environment that you control.

**Step 1. Send the request.** No beta header is needed.

```python
client = anthropic.Anthropic()

response = client.messages.create(
    model="claude-opus-5-6",
    max_tokens=1024,
    tools=[{"type": "computer_toolset_20260801"}],
    messages=[{"role": "user", "content": "Open the calculator on my desktop."}],
)
print(response)
```

That single entry in `tools` makes 17 member tools available, among them `screenshot`, `left_click`, `type` and `zoom`. You do not list the members one by one.

**Step 2. Find the calls.** A computer use call is a `tool_use` block shaped like this:

```json
{
  "type": "tool_use",
  "id": "toolu_017nJn3RgSCkTMwuZDb4uUov",
  "name": "screenshot",
  "toolset_name": "computer",
  "input": {}
}
```

The `toolset_name` value `"computer"` tells you which toolset the call belongs to, and `name` tells you which member to run.

**Step 3. Count the blocks.** One turn often holds several such blocks, an arrangement called a batch action. Nothing has happened on the desktop at this point, because Anthropic does not execute the calls. Your application runs them in order, returns one `tool_result` block for each `tool_use` block, and calls the API again.

**Step 4. Pick a way to continue.** You can write that handling yourself, start from a partner's integration, or use the computer toolset class that the Python and TypeScript SDKs provide for `computer_toolset_20260801`. The class is in beta.